`/plugin marketplace add <owner>/<repo>` adds a plugin marketplace (a catalog of plugins) in a Claude Code session, and Claude Code prints the marketplace's name once it has been added. The printed name is the `name` field of the marketplace's `marketplace.json`. Type it after `@` in the install command:

```
/plugin install <plugin>@<marketplace-name>
```

If the marketplace is third-party, Anthropic hasn't reviewed it, so read "Plugin security and trust" before adding it.